Devon already keeps four Claude Code sessions going at once. What tires him is the bookkeeping: opening each session, pasting the same rule about which branch to target, and remembering which one finished. He wonders whether any feature offers more than the parallelism he has.

Projects in Claude Code, in public beta on Pro, Max, Ultra, Team, and Enterprise plans, addresses that bookkeeping. Several Claude Code features let more than one session work at the same time, so parallel work alone is not the reason to create a project. The difference is that Claude starts and tracks the sessions instead of Devon, and every session starts from the same instructions. He states the branch rule once in the project's instructions, sends tasks to the project conversation, and Claude starts a thread for each or passes it to one already working in that area.